**Fixed fields for status, free text for the story**

A Claude agent is converting 60 lesson files for an online pottery course, and the developer has to decide how it should record its state between sessions. Two kinds of information need saving: whether each lesson's test passes, and looser remarks such as which glaze chart was confusing and what to try next.

The content decides the format. Structured information, such as test results or task status, belongs in JSON or another structured format, because that makes the schema requirements (the expected fields) explicit to Claude:

```json
{ "id": 1, "name": "lesson_import", "status": "passing" }
```

General progress and context work well as unstructured, freeform notes:

```text
Session 2 progress:
- Converted the wheel-throwing lessons
- Next: look at the glaze chart layout
```

The developer asks Claude to keep two files, `tests.json` for the first kind and `progress.txt` for the second.